**Q: I have my Zoom account ID, client ID and client secret. How do I turn those into a token for a WebSocket connection?**

The WebSocket guide in the Zoom plugin (Anthropic's knowledge-work-plugins repository) gets a Server-to-Server OAuth token with a POST to `https://zoom.us/oauth/token`. The form body carries `grant_type=account_credentials` and `account_id`. Two headers go with it: `Content-Type: application/x-www-form-urlencoded`, and `Authorization: Basic` followed by the base64 encoding of `clientId:clientSecret`.

```javascript
const axios = require('axios');

const credentials = Buffer.from(`${clientId}:${clientSecret}`).toString('base64');

const response = await axios.post(
  'https://zoom.us/oauth/token',
  new URLSearchParams({
    grant_type: 'account_credentials',
    account_id: accountId
  }),
  {
    headers: {
      'Authorization': `Basic ${credentials}`,
      'Content-Type': 'application/x-www-form-urlencoded'
    }
  }
);
```

In the guide, this request sits inside an async function named `getAccessToken(accountId, clientId, clientSecret)`.